`CreateBatchInference`, `GetBatchInference` and `ListBatchInferences` are the `aws-external-anthropic` actions to deny when batch processing on Claude Platform on AWS should be blocked. The IAM policy below denies them while allowing real-time inference, and it assumes SigV4 authentication. Workspace-scoped actions, account-wide actions and the conditioned STS grant each get their own Allow statement.

```json
{
  "Version": "2012-10-17",
  "Statement": [
    {
      "Effect": "Allow",
      "Action": [
        "aws-external-anthropic:CreateInference",
        "aws-external-anthropic:CountTokens",
        "aws-external-anthropic:GetModel",
        "aws-external-anthropic:ListModels",
        "aws-external-anthropic:GetWorkspace"
      ],
      "Resource": "arn:aws:aws-external-anthropic:*:*:workspace/*"
    },
    {
      "Effect": "Allow",
      "Action": ["aws-external-anthropic:ListWorkspaces", "sts:TagGetWebIdentityToken"],
      "Resource": "*"
    },
    {
      "Effect": "Allow",
      "Action": "sts:GetWebIdentityToken",
      "Resource": "*",
      "Condition": {
        "ForAnyValue:StringEquals": {
          "sts:IdentityTokenAudience": [
            "https://api.anthropic.com",
            "https://platform.claude.com"
          ]
        },
        "StringEquals": {
          "aws:CalledViaLast": "aws-external-anthropic.amazonaws.com"
        }
      }
    },
    {
      "Effect": "Deny",
      "Action": [
        "aws-external-anthropic:CreateBatchInference",
        "aws-external-anthropic:GetBatchInference",
        "aws-external-anthropic:ListBatchInferences"
      ],
      "Resource": "*"
    }
  ]
}
```